Asking an Owner for a new setup token years after installing a Claude Enterprise MCP tunnel has a specific reason: the credential that signs the server certificate must be replaced. When the tunnel stack's setup component created it, it's valid for 5 years, and requests fail if it's allowed to expire. The tunnel has room for just 2 unrevoked certificates of this kind, including expired ones. This signing credential is the certificate authority, or CA.